**Q: I'm new to the Restream plugin in Claude. Before I go live, is there anything that lets me look at my channels and account?**

The Restream plugin for Claude includes four channel and account tools. The tool list_channels lists channels, and get_current_user retrieves the current user. Two checking tools go with them: check_channel_api_access, which by its name checks a channel's API access, and check_event_channels_activation, which by its name checks the activation of an event's channels. Restream's Claude marketplace listing shows all four among the plugin's tools, alongside others for events, clips, recordings, analytics and chat.